Before signing off on a large claim against a distributor, the chief legal officer of a listed retailer asks her team what could go wrong for the company itself once the letter leaves the building.

The downside-tolerance question in the `/demand-intake` skill of Anthropic's claude-for-legal litigation-legal plugin breaks that into four checks. It is question 10, part of the strategic block asked for material demands or with `--full`.

- **Reputation:** what is the exposure if the dispute becomes public?
- **Precedent:** does the letter set a pattern that affects other matters?
- **Regulation and disclosure:** is this the kind of dispute that becomes a 10-Q item?
- **Insurance:** does sending the demand without tendering waive coverage?

The answers are written under Downside tolerance in the intake file. Because intake and drafting are separate steps, her team can pause for an insurance tender before drafting.